A software consultancy runs two Claude API agents. One migrates large codebases over very long sessions, and the other fixes lint errors in a few turns. An engineer proposes having both periodically boil their history down to a summary to reduce spend.

The Claude API offers this as compaction, a server-side edit that summarizes the conversation and continues from the summary. It pays only in sessions long enough to need it. In the runs Anthropic measured for the platform docs, compaction took roughly a third off the bill on the long run and saved nothing on the short run.

The migration agent is therefore the candidate, and the lint fixer can be left alone. Those measurements are directional, so the engineer should confirm the gain on the consultancy's own eval, counting cost per completed migration with the summarization call included.